When a Claude agent finishes a browser or desktop task, its driver (the object that operates the browser or desktop) is still open. You can hand it to another run, and you have to close it after the last one. In TypeScript that can be `await browser.close()` in a `finally` block, and in Python the driver can be opened in a `with` statement. The reason is that the tool runner in Anthropic's SDKs never closes the beta browser or computer toolset it was given.